**Four terms for building an eval on the Claude API**

An eval runs an application over a set of test cases and scores each output with a grader. The harness is the code around the model call. These four terms describe tools for checking whether the resulting numbers deserve trust.

**Oracle.** An input to the pipeline that ought to score near 100%: either the reference answers themselves or a variant expected to do that well. It goes through the whole pipeline before the first full pass. When the oracle does not pass, the fault lies in the harness or the grader.

**Null baseline.** The oracle's opposite, an input that ought to fail. Empty output, one constant answer for every case, and the majority class all qualify. A null baseline that gets through the whole pipeline without failing shows that the grader is too lenient. Running both the oracle and the null takes minutes, and the pair catches most wiring bugs before they cost a full pass.

**Rep.** One trial of one case. With a single rep, the score is a point estimate that has no error bar, so the runner must be able to repeat cases and each reported number must carry an interval. If two variants differ by less than the spread between runs, the difference is not meaningful.

**Trajectory.** The full record of one (case, rep) pair: every message, every tool call with its result, every error, and also what the grader received and what it returned. No other habit does as much to make an eval debuggable as saving these records. If an oracle run fails on a case, for example, that case's trajectory shows what the grader was given and how it responded.